Tendai's startup wants to run its own directory of Model Context Protocol (MCP) servers. He has begun sketching endpoints on a whiteboard, guessing at what a compatible directory ought to expose.

No guessing is needed, because a definition already exists. An "MCP Registry API" is any API that implements the OpenAPI spec defined by the MCP Registry. That spec is kept in the `modelcontextprotocol/registry` GitHub repository at `docs/reference/api/openapi.yaml`:

```
https://github.com/modelcontextprotocol/registry/blob/main/docs/reference/api/openapi.yaml
```

If Tendai's service implements that spec, it provides an MCP Registry API, and as a third-party service it counts as an "MCP registry" (lowercase), distinct from the Official MCP Registry at `https://registry.modelcontextprotocol.io`. He should keep in mind that the MCP Registry is in preview, so breaking changes may arrive before general availability.